With a week left before Anthropic converts his biotech company's Standard and Premium seats to usage-based Claude Enterprise seats, Kwame wants to be sure that old spending caps don't lock any scientist out. He is the organization's Primary Owner.

The review happens before the migration, starting in Organization settings → Usage. Under Spend limits by user, Kwame should read through the individual limits and raise any that won't cover that person's full usage. Those limits count only usage credits ("extra usage") on Standard and Premium seats, but they count everything a user consumes on usage-based seats. Group spend limits also stay in place and apply to all usage, so he should review them in the same sitting. If his organization has set a spend limit for the usage-based seat type, that figure needs a check as well.